The values of the request headers registered on an Anthropic OpenTelemetry destination cannot be read back: they are write-only, and they are never returned. What a Terraform configuration can check is which headers are registered, by name. Those names come back as a list of strings in `header_names`, a read-only attribute of the `anthropic_telemetry_destination` data source in Anthropic's Terraform provider, `anthropics/anthropic`.